SAP MDK MCP Server is a plugin in the Claude marketplace, listed at https://claude.com/marketplace/plugins/sap-mdk-mcp-server. The MDK in its name stands for SAP Mobile Development Kit. Its listing describes what it provides in these words: "AI-assisted development of SAP Mobile Development Kit (MDK) applications." The listing page carries an "Add to Claude" link for the plugin.